**Q: Our releases vary a lot. Some have schema changes, some break our public API. Will the Engineering plugin's deploy checklist adapt, or is it always the same list?**

It adapts to what you tell it about the deploy. The `/deploy-checklist` skill in Anthropic's knowledge-work-plugins repository gives three examples of statements and what each one adds:

- "We use feature flags" adds flag verification steps.
- "This includes a database migration" adds migration-specific checks.
- "This is a breaking API change" adds consumer notification steps.

For your schema changes, mention the database migration when you run the skill. For a release that breaks your API, say so, and the checklist gains steps for notifying the API's consumers.